**Stopping Claude from loading any packaged instructions**

Gareth teaches an introductory programming course and demonstrates Claude Code in lectures. His laptop has collected dozens of saved procedures over the months, and he doesn't want Claude pulling any of them in while students watch.

Those procedures are skills, and Claude invokes them through a single tool called Skill. By default Claude can invoke any skill that doesn't set `disable-model-invocation: true`. Gareth doesn't have to edit each file, because denying the tool covers all of them. He opens `/permissions` in Claude Code and adds the bare tool name to the deny rules:

```text
# Add to deny rules:
Skill
```

With that rule in place, all skills are disabled for Claude. To block only some of them, he would name them in narrower rules such as `Skill(deploy *)`.